**Claude models on Bedrock that take every prefix**

Claude Opus 5.5 and the seven other models below take all five inference profile prefixes on Amazon Bedrock: `global`, `us`, `eu`, `jp` and `au`. A prefix goes before the base ID and sets where AWS routes the request.

| Claude model | Base Bedrock ID |
|---|---|
| Opus 5.5 | `anthropic.claude-opus-5-5` |
| Opus 4.8 | `anthropic.claude-opus-4-8` |
| Opus 4.7 | `anthropic.claude-opus-4-7` |
| Sonnet 5.5 | `anthropic.claude-sonnet-5-5` |
| Sonnet 4.6 | `anthropic.claude-sonnet-4-6` |
| Sonnet 4.5 (deprecated) | `anthropic.claude-sonnet-4-5-20250929-v1:0` |
| Haiku 5.5 | `anthropic.claude-haiku-5-5` |
| Haiku 4.5 | `anthropic.claude-haiku-4-5-20251001-v1:0` |